Running out of token budget disqualifies a JSON answer from Claude Sonnet 5.5 in both ways of requesting it. A parser that digs prompt-requested JSON out of `text` blocks should mark such a response as failed. Code using structured outputs should do the same and send the request again, no matter that the returned text parses cleanly. The Claude API signals this condition in the response's `stop_reason` field, whose value is then `"max_tokens"`.